A support ticket either lands with the right team or person the first time, or it ends up needing reassignment. Whether Claude or a non-LLM system makes the call, both outcomes have targets. First-try correct assignments are often benchmarked at 90–95 percent of tickets, a figure that shifts with the support structure's complexity. Reassignments should stay under 10 percent, and the best systems see 5 percent or fewer. The first figure is routing accuracy and the second is the rerouting rate.